`cited_text`, a field of the `search_result_location` citation in the Claude Messages API, reproduces the text of the blocks a citation covers and nothing else. Which blocks those are is given by two neighboring fields, `start_block_index` and `end_block_index`, which mark a slice of the `content` array in the cited `search_result` block (the block that carries your retrieved material). The value equals `content[start_block_index:end_block_index]` joined together. Supported models such as `claude-opus-5-6` cite whole text blocks, never substrings within a block, and `cited_text` is not counted toward output tokens.